Hana's Claude Code plugin already has an `.lsp.json` file at its root. She now wants to pull in language server settings kept in another folder and swap out the Go entry, without rewriting the original file.

The `lspServers` key in the plugin manifest, `.claude-plugin/plugin.json`, handles both jobs. It declares LSP (Language Server Protocol) servers as a `.json` file path, an inline map of server name to config, or an array of either. Claude Code loads `.lsp.json` first and then each declared config in order, with a later server name replacing an earlier one.

```json
{
  "lspServers": [
    "./config/more-lsp.json",
    {
      "go": {
        "command": "gopls",
        "args": ["serve"],
        "extensionToLanguage": { ".go": "go" }
      }
    }
  ]
}
```

Because the inline `go` entry comes last, it takes the place of any `go` server in `.lsp.json` or `config/more-lsp.json`.